**Q: I'm behind a TLS-inspecting proxy on Linux and figured `CURL_CA_BUNDLE` alone would cover the Claude Code install. Isn't it all curl?**

No, on macOS and Linux you set two variables. `CURL_CA_BUNDLE` covers the install script's `curl` downloads, while `NODE_EXTRA_CA_CERTS` covers the `claude install` command that the script runs afterward. Point both at a PEM file holding your proxy's root CA certificate, which IT can provide, and run the script in the same terminal:

```bash
export CURL_CA_BUNDLE=/path/to/corporate-ca.pem
export NODE_EXTRA_CA_CERTS=/path/to/corporate-ca.pem
curl -fsSL https://claude.ai/install.sh | bash
```

Should certificate errors such as `unable to verify the first certificate` continue, ask IT for a file that contains both the public root certificates and the proxy's full CA chain, and set both variables to that file.